**Q: `PreToolUse` and `SessionStart` show up on the Rootly plugin's page. When do those run?**

Both are included in the Rootly plugin for Claude, the incident management plugin listed in the Claude plugin marketplace, and each runs at a particular moment. `PreToolUse` runs before a tool call. `SessionStart` runs when a session starts. The names reflect the timing: the first comes ahead of a tool being used, while the second is tied to the beginning of a session. They appear under "What's included" in the plugin's listing, along with items such as `alert`, `brief` and `deploy-guardian`.